A Go service tests mobile apps by sending screenshots to Claude Opus 4.6, converting the positions it gets back into taps, and compacting the conversation once it reaches a token count measured long ago. Its maintainers want to run it on Claude Fable 5.2.

Their old measurements need redoing. When code moves from Claude Opus 4.6 or earlier to `claude-fable-5-2`, the same text can take more tokens. The maintainers should recount their prompts first, then revisit the output limit and the compaction trigger, meaning the token count at which history gets condensed. The limit is `MaxTokens` in Go and C#, `maxTokens` in Java and PHP, and `max_tokens` otherwise.

Screenshots change too. Compared with Claude Opus 4.6 or earlier, images sent to Claude Fable 5.2 come with higher resolution and token cost, so the budget must allow for it. Any code that rescales coordinates, such as the tap conversion, needs updating.